"Who is responsible for stopping a job?" asks a developer at a dental-supply wholesaler, whose catalogue-pricing agent runs its tools on company servers. The code has one piece that fetches jobs and another that carries them out, and both seem able to signal the end.

In a Claude Managed Agents self-hosted setup, the first piece is the work poller and the second is `handle_item()`, which services one already-claimed work item. The poller has an auto-stop option that posts a stop signal after the iterator exits. Since `handle_item` force-stops the item itself, auto-stop is switched off whenever the poller's items are handed to it.

The spelling depends on the SDK:

| Language | Poller setting |
|---|---|
| Python | `auto_stop=False` |
| TypeScript | `autoStop: false` |
| Go | `AutoStop: param.NewOpt(false)` |

The wholesaler's webhook-woken worker sets this option next to drain mode and non-blocking polling, and leaves stopping to the item handler.